**`anthropic.BetaMCPToolResultBlock`: error flag and raw content**

`BetaMCPToolResultBlock` is the content block that carries an MCP tool's result when a Go program uses the MCP connector, the Claude API beta for tools on remote MCP servers. It arrives in `response.Content`. The `IsError` field flags a result that is an error, and `b.JSON.Content.Raw()` returns the block's raw content.

```go
for _, block := range response.Content {
    switch b := block.AsAny().(type) {
    case anthropic.BetaMCPToolResultBlock:
        fmt.Println("result:", b.IsError, b.JSON.Content.Raw())
    }
}
```